**The `xhigh` effort level in Claude Code**

`xhigh` is an effort level that Claude Code 2.1.111 added on April 16, 2026, for Claude Opus 4.7. Effort levels tune the balance between speed and intelligence, and `xhigh` was placed above `high` and below `max`. The release offered three ways to choose it: the `/effort` command, the `--effort` flag, and the model picker. It was specific to Opus 4.7 in that release, and other models fell back to `high`.

```bash
claude --effort xhigh
```